The Claude Code VS Code extension is for working inside VS Code without switching to a terminal. It offers inline diffs, an integrated terminal, and file context. The Claude Code JetBrains extension plays the matching role for IntelliJ, PyCharm, WebStorm, and other JetBrains IDEs, where it provides a diff viewer, selection sharing, and a terminal session.